**Q: As an admin, can I give a cloud environment its own list of allowed domains from admin settings, or is that only in the dialog on claude.ai/code?**

You can do it from admin settings. The Claude Code 2.1.271 release of September 14, 2026 added a Custom network access option to the Cloud environments editor in the admin settings of Claude Code on the web.

The option came with an allowed-domains list, and it was the same list that the environment dialog on claude.ai/code offers. If you have used that dialog to name the domains an environment may reach, the admin editor's Custom option gave you the matching control. Open the Cloud environments editor and choose Custom for network access to get to the list.